**I retried a call on a Ruby SDK message thread and the file I attached arrived empty. What went wrong?**

Most likely the file wasn't rewound. For a retry on a message thread (beta) in the Anthropic Ruby SDK, any files you passed must stay open and unchanged, and who rewinds them depends on the resumption setting.

With resumption on, the thread rewinds the files for you. With resumption off, you have to rewind them yourself before retrying, or they are sent empty.

Pipes are a separate case because they can't be rewound at all. Read a pipe's contents into a string first and pass the string.